**Which model do I get by default in Claude on a paid plan?**

Anthropic's article "Using Claude Opus 5.5 as your daily driver for knowledge work," dated November 12, 2026, said that Claude Opus 5.5 had become the default model in Claude on four plans: Pro, Max, Ultra, and Team. As of that date, Opus 5.5 was the standard selection for people on those plans. The same article compared Opus 5.5 with Anthropic's other current models, which it listed as Claude Haiku 5.5, Claude Sonnet 5.5, and Claude Fable 5.2, and gave advice on using Opus 5.5 for knowledge work such as research, analysis, and writing.